A personal trainer wants a small app where clients log their workouts, but she has never written code. Hostinger Horizons was built for this kind of user. Hostinger partnered with Anthropic to launch it as an AI-powered website and web app builder that turns natural language prompts, meaning ordinary written descriptions, into fully functional online presences. Anthropic's case study says the goal was to serve less-technical users such as entrepreneurs and business owners. The user describes a functional idea, and a fitness tracker or a specialized tool for a business are the examples the case study gives. The system then creates an actual, working application customized to that person's specific needs. For the trainer, the work starts with writing out what her tracker should do.